Owen keeps a note file titled "paste this first." It explains what counts as a risky account for his largest customer, a regional bank, and how he likes the summary laid out. Each month he copies it into a new conversation before asking for a health review.

Since he tracks this account on an ongoing basis, a Claude Cowork project suits him better. He already has a working folder, meaning the folder on his machine that holds the usage export, success plan and NPS (Net Promoter Score) responses, which Cowork reads from and writes the summary to. Creating a Cowork project from that folder keeps his health criteria, instructions and memory attached. The next red, yellow or green review of the account starts with those already in place.